**Can I size a database table at exactly 1,000 thread rows per workflow run in Claude Managed Agents? That's the agent maximum, after all.**

Leave room beyond that, because agents and threads aren't counted the same way. With dynamic workflows (beta), a workflow is a program the agent writes to run other agents, and it can start at most 1,000 agents over the run's whole life. Each agent works in a session thread that the server creates. When an agent fails, the server can run it again on a new thread, so the thread count for a run might exceed 1,000.

The session's child-thread limit won't bound your table either. A workflow run's threads are exempt from that limit.